**An unexpected note during a news roundup**

A communications assistant asks Cowork in Claude Desktop to look through several news sites for mentions of her company's product launch. Partway through, a note about copyright shows up among the task's steps, and she wonders whether she did something wrong.

What she sees is the copyright-access notice. Claude Desktop v1.19367.0 (2026-07-07) added it to the Cowork session timeline, the running record of a session. It appears when Claude in Chrome first operates on certain news publisher sites. Two details explain when to expect it. It is tied to certain news publisher sites, not to every website, and it is triggered when Claude in Chrome first operates there. Her roundup brought Claude in Chrome to one such publisher, which is why the notice appeared in her timeline.